The internal endpoint of a 3D-print preparation agent looks harmless: a sandbox calls it with a shop name in the request, and it replies with that shop's Claude credential. Each print shop pays for its own usage.

The flaw is that the sandbox chooses the name. It runs code that the developer doesn't fully control, and whoever holds a customer's access token can bill that customer until the token expires.

For Linked billing, part of Claude Platform OAuth (a Beta Service), the rule is to decide which customer a sandbox serves from the sandbox's own identity, such as its pod identity. A value that the sandbox sends must never settle it. The back end should work out which shop that identity belongs to and send the sandbox only that shop's access token.